**Worked Example: Scopes for a Read-Only Zoom Phone Inventory Tool**

Suppose a developer is building a tool that displays Zoom Phone common areas, device line keys and recent call activity without changing anything. The developer looks up each endpoint in the granular OAuth scopes reference of the partner-built Zoom plugin, found in the anthropics/knowledge-work-plugins repository. That reference lists the colon-separated scope strings for each Zoom API endpoint.

The first screen calls "List common areas" and then "Get common area details". One scope covers both, since the reference lists `phone:read:common_area:admin` or `phone:read:common_area:master` for each.

A second screen calls "Get device line keys information". Here the reference shows three forms: the unsuffixed `phone:read:device_line_keys`, plus `phone:read:device_line_keys:admin` and `phone:read:device_line_keys:master`. The related endpoint "Batch update device line key position" uses `phone:update:device_line_keys`, also listed with `:admin` and `:master`, but a read-only tool does not call it.

The third screen draws on the Dashboard endpoints. "List call logs" and "List past call metrics" are both listed with `phone:read:list_call_logs:admin` or `phone:read:list_call_logs:master`. Opening a single entry through "Get call details from call log" requires a different name, `phone:read:call_log:admin` or `phone:read:call_log:master`.

Choosing the `:admin` variant throughout, the developer arrives at four scopes for six endpoints:

```
phone:read:common_area:admin
phone:read:device_line_keys:admin
phone:read:list_call_logs:admin
phone:read:call_log:admin
```

Every entry has a `:master` counterpart in the reference, and among these four only the device line keys scope was looked up in a row that also shows a form without a suffix.